Where does the credential for an MCP server go in Claude Managed Agents, if the server itself is declared on the agent? It goes into a vault, and injection happens at the session. That division is how the MCP connector works. Over time the developer can rotate the credential, add another, rely on OAuth refresh, or archive the vault, alongside the initial create operation.